**Q: My agents have a tool that creates a ticket. During a workflow run I got two tickets for the same item. I thought each piece of work ran exactly once?**

That isn't promised. In Claude Managed Agents (beta), a workflow run executes a program that the agent wrote to run many agents, each in its own session thread. A run can create more than one thread for the same piece of work, so the same tool call can reach your system again from a different thread.

Make the tools your agents call safe to call twice. For the ticket tool, one way is to check whether a ticket already exists for that item and return it instead of creating another.